**A long wait before a spend limit error appears**

Users of Claude Desktop may wait about three minutes or longer for an error after an LLM gateway has blocked them at a spend limit. The app spends that time retrying, which it can do when the gateway answered with `429`. The eventual error reads **Stopped by a limit** in the Claude tab and, in the general case, **Server is temporarily limiting requests** in the Code tab. To prevent the retries, the gateway's `429` response carries `x-should-retry: false`.